**How a small business report becomes repeatable**

To run the same report again next week or next month, something has to be saved that defines it. In Anthropic's Small Business plugin, found in the anthropics/knowledge-work-plugins repository on GitHub, that saved item is a structured definition settled ahead of any data pull. Every report resolves to this structure first. The report-builder skill calls it the report spec.